Once single sign-on (SSO) is in place, a Claude Team plan can provision its users by Invite only or by JIT, and Enterprise plan and Claude Console organizations have those two methods as well. A third method is more restricted. Enterprise plan organizations and eligible Console organizations can enable it, Team plans can't, and neither can a Console organization that has merged with a Team plan's parent organization (the entity storing shared SSO settings). The restricted method is SCIM provisioning.